**Q: My older Python Agent SDK code sets `max_thinking_tokens`. A teammate added `thinking` to the same options. Which one wins, and where does `effort` fit in?**

The `thinking` option wins. In `ClaudeAgentOptions`, `thinking` takes a `ThinkingConfig`, controls extended thinking behavior, and takes precedence over `max_thinking_tokens`. That older option, the maximum number of tokens for thinking blocks, is deprecated, so move your configuration to `thinking` and remove it.

The `effort` option is a separate field. It takes an `EffortLevel` and sets the effort level for thinking depth. All three options default to `None`.